**Bringing back a disabled encryption key version**

During a cleanup of old encryption keys, a developer at a translation agency disables a key version in Google Cloud. It turns out to be the one for the Cloud Storage bucket used by the agency's Claude workspace, and new objects stop arriving.

The bucket is customer-owned storage in Enterprise Frontier Safeguards (EFS), a beta Claude Platform offering that keeps a workspace's Sealed Safety Data in your own cloud account. To restore a bucket whose key version is disabled, run:

```bash
gcloud kms keys versions enable
```

If the version is scheduled for destruction, run `restore` first and `enable` afterward.

Only three kinds of failure have a self-service fix: changed grants or settings, a deleted custom role, and a disabled key version. For anything else that stops the bucket from working, contact your Anthropic account team.